**Does the canvas-design skill stop once the poster is rendered?**

No. The canvas-design skill, defined in `skills/canvas-design/SKILL.md` in Anthropic's GitHub repository anthropics/skills, directs Claude to write a design philosophy as a .md file and then express it on a canvas as a .pdf or .png. After the canvas is made, a part headed "FINAL STEP" calls for one more round of work. Claude is told to take a second pass, return to the code that produced the piece, and refine and polish it further. The stated goal of that pass is to make the work "a philosophically designed masterpiece."